**Which launch commands work for custom connectors in Claude Science on Windows**

A custom connector started by `npm`, or by a `.bat`, `.cmd`, or `.ps1` file, is unsupported in the Windows version of the Claude Science desktop app. The local command has to begin with `python`, `node`, `npx`, or a program's full path. Two other Windows specifics apply: PowerShell is the shell Claude uses for commands, and anyone looking for NVIDIA BioNeMo NIM will find no **Model endpoints** section under **Settings** > **Compute**. This standalone app is closed, and access ran until December 16, 2026 (Enterprise: January 8, 2027).